# Two tokens and two lifetimes in Azure federation with the Claude API

An Azure workload that uses Workload Identity Federation handles two tokens. It first fetches a JSON Web Token from Microsoft Entra ID for its managed identity. It then presents that token at `POST /v1/oauth/token`, receives an Anthropic access token, and calls Claude with it. A different setting relates to each token.

**The incoming Entra token.** `max_jwt_lifetime_seconds` belongs to the federation issuer, the record that registers your Entra tenant with Anthropic. For managed identities with v2.0 tokens the record looks like this:

```json
{
  "name": "azure-prod-tenant",
  "issuer_url": "https://login.microsoftonline.com/<TENANT_ID>/v2.0",
  "jwks": { "type": "discovery" },
  "max_jwt_lifetime_seconds": 86400
}
```

The value `86400` follows from Azure's behavior. Azure issues managed identity tokens with as much as 24 hours between `iat` and `exp`, keeps each resource's token cached over that window, and provides no way to force an early refresh. An issuer left at the 1-hour default rejects such tokens, and the caller sees only an opaque `401` `authentication_error` reading `Authentication failed`.

Accepting long-lived tokens also lengthens the time in which a leaked Entra token remains exchangeable. Disabling the federation rule is the step to take after a leak. Matching tightly on `oid`, the managed identity's object ID, limits which identities can exchange a token.

**The outgoing Anthropic token.** `token_lifetime_seconds` belongs to the federation rule, the record that matches token claims and targets a service account. A value such as `600` sets how long the returned Anthropic access token lasts and says nothing about the Entra token.

Application code does not have to track that expiry. Given an identity token option, such as `identity_token_provider` in Python, the Anthropic SDK runs the exchange and refreshes the access token. Where the option takes a token provider, the SDK calls the provider again at each refresh.